**Cancelled on screen, still alive underneath**

A grant-writing service shows each application as a progress card. When one session reached its spending limit, a staff member pressed cancel and the card was marked ended. After finance raised the limit, that application started moving again.

The service uses Claude Managed Agents with dynamic workflows, a multiagent feature whose work proceeds in runs. With a run open and the session at its budget cap, a `user.interrupt` ends no run, because the budget has already paused the runs. The cancel press had no effect on them.

The cards should follow the run events instead of assuming the outcome of a click. Each run that the budget pauses gets `workflow_run.status_idle`, and it gets `workflow_run.status_running` when it resumes. Mapping the first to "paused" and the second to "in progress" keeps the display accurate.